**Q: Which skills does `rfq-to-quote` actually chain together, and does it do any work of its own?**

`rfq-to-quote` is Chain 1 of Anthropic's Claude for Manufacturing plugin, which lives in the GitHub repository anthropics/claude-plugins-official. It takes a request for quote (RFQ) through to a drafted quote using three member skills: `customer-inquiry-intake`, `data-consolidate` and `quote-build`. It also does one piece of the work directly. The design step is run by `rfq-to-quote` itself and is not one of the member skills. The order is `customer-inquiry-intake`, then `data-consolidate`, then the design step, then `quote-build`. The plugin is a reference implementation, provided as is and not actively maintained.